# Code review: handling advisor tool results (Claude Messages API, beta)

The Python function under review processes `advisor_tool_result` blocks, which is how a beta Claude Messages API response (`POST /v1/messages`) reports the outcome of the advisor tool.

```python
def advice(block):
    return block["content"]["text"]
```

**Comment 1: two of the three shapes have no `text`.** Alongside `tool_use_id`, the block's `content` can be an `advisor_result` (`text` and `stop_reason`), an `advisor_redacted_result` (`encrypted_content` and `stop_reason`), or an `advisor_tool_result_error` (`error_code`). The function raises `KeyError` on the last two.

**Comment 2: truncation goes unnoticed.** `stop_reason` is the stop reason of the advisor sub-inference, meaning the advisor model's own generation. It can be null, and it draws on the same values as the top-level message `stop_reason`. On an `advisor_result`, the value `max_tokens` says the advice was cut off, either at the tool's `max_tokens` value or at the advisor model's policy cap.

**Comment 3: leave redacted output alone.** In an `advisor_redacted_result`, `encrypted_content` is an opaque blob that holds the advisor's output. Round-trip it verbatim. Do not inspect it and do not modify it.

**Comment 4: surface the error code.** The seven possible values are `max_uses_exceeded`, `prompt_too_long`, `too_many_requests`, `overloaded`, `unavailable`, `execution_time_exceeded` and `model_not_found`.

Suggested revision:

```python
def advice(block):
    inner = block["content"]
    if inner["type"] == "advisor_tool_result_error":
        return {"error": inner["error_code"]}
    if inner["type"] == "advisor_redacted_result":
        # the block stays unchanged; encrypted_content is never parsed
        return {"redacted": True, "stop_reason": inner["stop_reason"]}
    return {
        "text": inner["text"],
        "truncated": inner["stop_reason"] == "max_tokens",
    }
```